Generating the TRES Finance Cost Basis Inventory report (`COST_BASIS_INVENTORY`) requires one asset-class id, so that id has to be looked up first. As documented by tres-report-create, the report-generating skill in the TRES Finance plugin for Claude Code, the lookup goes through the `assetClass` GraphQL query, whose results pair each `id` with a `name` and `symbol`:

```graphql
query { assetClass(limit: N) { results { id name symbol } } }
```